**Q: Where's the rate card for Claude's text editor tool? I can't find a dollar price for it anywhere.**

There isn't a separate one. The text editor tool is priced the way other tools used with Claude are: you pay the ordinary input and output token prices of the Claude model serving the request. The dollar cost therefore follows your choice of model. On Claude Opus 5.6, base input tokens cost $4 and output tokens $20 per million tokens, while Claude Sonnet 5.6 charges $2 and $10.

Remember that the tool adds input tokens of its own. For `text_editor_20250728`, that is 974 on Claude 4.7 and later models and Claude Mythos Preview, and 745 on Claude 4.6 and earlier models.